**How do I tell if `CMA_orchestrate_issue_to_pr.py` ran successfully?**

Check `.gh-state/pr_101.json`, a state file in the `.gh-state/` directory where the `gh-mock` script (a bash fake of the relevant `gh` subcommands) persists its state. After a healthy run of this Claude Managed Agents cookbook from anthropics/claude-cookbooks, that file shows three things:

- `state: merged`
- `ci/test: pass`
- an `APPROVED` review

The mock plants two obstacles on the way to that ending. CI fails with a pytest traceback when the first fix is incomplete, and the mock reviewer-bot blocks the merge if `slugify()` lacks a docstring. A healthy run finishes with the CI check passing, the review approved and the pull request merged.